**Uninstalling Claude Code with apk**

An apk uninstall of Claude Code takes three commands, one each for the package, the repository line, and the key:

```sh
apk del claude-code
sed -i '\|downloads.claude.ai/claude-code/apk|d' /etc/apk/repositories
rm /etc/apk/keys/claude-code.rsa.pub
```

The first removes the `claude-code` package. The `sed` command edits `/etc/apk/repositories` and drops the line that points to Claude Code's apk repository. The final command deletes the repository's key file, `claude-code.rsa.pub`, from `/etc/apk/keys`.